The lite report produced in a `/claude-api hillclimb` run on a Claude-powered app displays the primary metric and no other, so it cannot stand in for the per-round status table. Guardrail, perf, `$/run` and `spend` columns are carried by the markdown table, which therefore gets pasted under the round's chat headline. The full viewer is different: its Summary tab at `report.html#tab=summary` is exactly that table, sortable and with the diff drawer one click away, so a pointer to it takes the table's place.